The finance lead at a small legal-research startup saw a headline figure for what Anthropic gives founders and asked how it was calculated before putting it in a budget.

Under Claude Startups, Anthropic's program for founders building on Claude, members can get up to $7,000 in Claude products and credits, according to the October 6, 2026 announcement. The total has two parts. One year of Claude Team with five Premium seats at $100 per seat per month, billed annually, comes to $6,000. A one-time API credit adds $1,000. The $7,000 is a ceiling: Anthropic says actual value depends on the number and type of seats a company takes, so a team using fewer seats would receive less. The credits are subject to Anthropic's Supplemental Credit Terms.